Does every MCP server need a new name for Claude Sonnet 5.6? No. If the name is short and contains nothing except ASCII letters, digits, underscores, and hyphens, no change is needed. For anything else, the procedure is to try the name and rename the server when the API rejects it. Punctuation can be the culprit: a colon causes the MCP connector request to fail with a 400 error on Claude Sonnet 5.6, which is what happens with the name `localhost:8080`.